**Q: If I turn on an MCP allowlist for Claude Code, will it break the VS Code integration? I'd hate to lock down servers and get a pile of complaints from people using the IDE.**

It won't, because some built-in MCP servers skip the `allowedMcpServers` check. One is the `ide` server, which Claude Code connects to in a running VS Code or JetBrains IDE. Another is Claude in Chrome when it's used in terminal sessions.

You don't need to write allowlist entries for those two. They are examples of exempt built-in servers, and the exemption covers some built-ins rather than all of them. For Claude in Chrome, keep the condition in mind: the exemption is for terminal sessions.